`CLAUDE_CONFIG_DIR` is an environment variable that Claude Code reads to decide where your personal data is kept. By default, personal settings, session history, and plugins are stored in `~/.claude`, the directory in your home folder that applies to all your projects on the machine. When `CLAUDE_CONFIG_DIR` is set, Claude Code keeps those personal settings, session history, and plugins in a different directory.